`application` and `passthrough` are the values of `access_type` on a Claude Platform user profile, the record for one end customer. `application` is for an end customer who uses your product, and it's the default that gets set when the field is omitted. `passthrough` is for a company that buys API access from you, such as through your gateway, and you have to send it yourself. With the Anthropic Python SDK:

```python
import anthropic

client = anthropic.Anthropic()

profile = client.user_profiles.create(
    access_type="passthrough",
)
```